Some Claude Tag Bundles carry an attachment that the API does not support editing, and claude.ai is the only place where such a Bundle can be changed. An attempt to add a credential (a secret for an outside service) to one of them through the beta Create Bundle Credential endpoint fails with status 400. The response body identifies the cause by setting `error.details.error_code` to `bundle_attachment_not_supported`.